A slug is the identifier of a matter in the matter-workspace skill of Anthropic's privacy-legal plugin (claude-for-legal repository). Slugs are lowercase with hyphens, as in `acme-msa-2026`, `zenith-renewal` and `vendor-xyz-nda`. The first step of the `new <slug>` subcommand is to confirm that the slug is not already present in either of these locations, and to ask the user for a different slug if it is reused:

```
matters/<slug>/
matters/_archived/<slug>/
```